The chief technology officer of a logistics firm has a small platform team and must decide who will host a new agent.

Anthropic's forward deployed engineering (FDE) playbook of December 7, 2026 names three places for an agent's runtime and infrastructure. Anthropic can host them through Claude Managed Agents, in public beta. A third-party provider can host them. They can also sit inside the company's own infrastructure, where Self-hosted Claude Managed Agents keeps the managed harness while the agent runs on premises.

In the FDE team's experience, teams usually decide on existing constraints rather than on the agent itself: where the data can go, what the platform team already operates, and who will maintain the agent after handover. They also weigh how much infrastructure they want to manage, and have the capacity to manage, themselves.